# How to test `clear-addin-cache.sh` in a sandbox

These steps come from the `verify` skill of claude-for-msft-365-install, a plugin in Anthropic's `anthropics/financial-services` repository. They work because each of the plugin's macOS scripts derives its Office paths from `$HOME`; pointing that variable at a scratch folder lets destructive code run with no real Office data at risk.

**1. Build the folder tree.** Create a `Data/Documents/wef` folder, where add-in manifests live, for Excel, Word and Powerpoint, then plant a dummy manifest.

```bash
S=<scratchpad>/sandbox
for app in Excel Word Powerpoint; do
  mkdir -p "$S/Library/Containers/com.microsoft.$app/Data/Documents/wef"
done
printf '<x/>' > "$S/Library/Containers/com.microsoft.Excel/Data/Documents/wef/aaaaaaaa-1111-1111-1111-111111111111.manifest-a.xml"
```

**2. Seed more than one file.** The skill asks for at least two add-in IDs across two apps, written in mixed upper and lowercase. Each property has exposed a real bug. One was a cross-app blast radius. The other was a case-sensitive glob that reported "already clear" and sent admins to a folder-wide wipe.

**3. Run all three modes.** Without arguments the script lists. Given `--id <GUID>` it performs a dry run, and adding `--apply` makes the operation destructive.

```bash
HOME=$S ./scripts/clear-addin-cache.sh                      # list
HOME=$S ./scripts/clear-addin-cache.sh --id <GUID>          # dry-run
HOME=$S ./scripts/clear-addin-cache.sh --id <GUID> --apply  # destructive
```

**4. Probe the argument parser.** Try a flag as the last argument, with nothing after it. When `--flag` is the final argument, `shift 2` fails under `set -e`, and the script exits 1 while printing nothing at all. The remedy is a `[ $# -ge 2 ]` guard on each flag.